**Nothing happens after attaching a memory store on a Mac**

You attach a memory store to a Claude Managed Agents session in a self-hosted environment (beta), the worker runs on macOS, and the session just sits idle without emitting an error event. One cause to rule out is host preparation. A worker that is unable to create the store's directory gives up on the work item, and on a Mac that happens when `/mnt` hasn't been linked to the writable data volume. Run `ls -ld /mnt /mnt/memory` to see whether the macOS `/mnt/memory` setup is missing.